A "don't think" instruction in the prompt makes internal tags such as `<thinking>` more likely to appear in Claude's text when thinking is off. On the Claude API this applies to Claude Opus 5 with `{"type": "disabled"}` and equally to Claude Sonnet 5.5 with `{"type": "between_tools"}`. Adaptive thinking at lower effort is the first fix for tags or tool calls showing in the text. Where thinking has to remain off, delete every instruction of that kind.